**The seven-day wait on PyPI releases in Claude Science**

The seven-day wait is a precaution that applies to some Python installs in Claude Science, which is in beta on paid Claude plans. These installs skip any release on PyPI, the Python package index, that is less than seven days old, in case the release was hijacked. The wait has two possible effects: you may end up with an earlier version of the package, or the install may fail. Not every Python install in Claude Science applies it.